The backend of a farm-equipment rental marketplace answers at `https://hooks.corp.internal:8443`, a name that resolves only on the company network. The team wants Anthropic to call it when a Claude Managed Agents session finishes a turn of work and goes idle.

Managed Agents webhooks deliver that kind of notification, but the address fails two of the three URL requirements. A webhook endpoint must meet all of these:

- It uses HTTPS.
- It is on port 443.
- Its hostname is publicly resolvable.

The scheme is fine, while port 8443 and the internal-only name are not. The team needs to expose the handler at a public hostname over HTTPS on port 443, then enter that URL in the Console under Manage -> Webhooks, the only place to register endpoints. Since the route is now public, the handler verifies each delivery's signature with `client.beta.webhooks.unwrap()` before acting.